Spend stays unchanged when one skill in the Reddit Ads Optimizer – Automations.app plugin for Claude examines Reddit Ads delivery. According to the plugin's marketplace listing, that skill looks at delivery and at marginal efficiency, and it does so as a review only, with no adjustment to spend. Its name is reddit-ads-budget-pacing, and it is one of nine read-only skills in the plugin.